**Any way to watch a Managed Agents session from my shell and approve tools there?**

Use `ant beta:sessions connect`, which arrived in version 1.32.0 of the `ant` CLI on September 10, 2026. The command attaches your terminal to a Claude Managed Agents session. Once attached, you can follow the session live, send it messages, and allow or deny tool calls that are waiting for approval.

There is also an alternative to the terminal view. Passing the `--web` flag to `ant beta:sessions connect` serves the Claude Console's session viewer locally and opens the session in that viewer instead.

If your CLI doesn't recognize the command, check whether the installed version of `ant` is older than 1.32.0.